**Comparing the Three Skill-Chaining Patterns in the Zoom Plugin**

The partner-built Zoom plugin for Claude, kept in Anthropic's knowledge-work-plugins repository, describes three ways to chain its skills in the "APIs vs MCP Routing" guide. A skill chain is an ordered list of plugin skills, each covering one part of an integration. MCP (Model Context Protocol) is the route by which AI agents call Zoom tools.

| Pattern | Name | Skills in order |
|---|---|---|
| A | API-only deterministic backend | `zoom-oauth`, `zoom-rest-api`, `zoom-webhooks` if needed |
| B | MCP-first AI tool workflows | `zoom-oauth`, `zoom-mcp` |
| C | Hybrid enterprise AI architecture | `zoom-rest-api`, `zoom-webhooks` or `zoom-websockets`, `zoom-mcp` |

Patterns A and B both open with `zoom-oauth`, but for different purposes. In Pattern A it handles app auth and the token lifecycle. In Pattern B it supplies the user OAuth token that the MCP server requires.

The job given to `zoom-rest-api` also differs. Pattern A uses it for create, read, update and reporting endpoints. Pattern C assigns it provisioning, policy and configuration, and scheduled ingestion jobs.

Events are optional in Pattern A, where `zoom-webhooks` is added for async event processing only if needed. Pattern C makes event ingestion its second step and allows either `zoom-webhooks` or `zoom-websockets` to handle it. Pattern B lists no event step.

Finally, `zoom-mcp` is absent from Pattern A. In Pattern B it does the main work: semantic meeting search, summaries, recordings and transcripts, and tool invocation. In Pattern C it is the last step, exposing curated higher-level tools for AI Companion or external agents.